**Quick curl for listing a skill's versions?**

*Just want to check from the terminal, straight against Anthropic's API, no SDK. What's the command?*

Set `SKILL_ID` to the skill's identifier and `ANTHROPIC_API_KEY` to your key, then run:

```bash
curl https://api.anthropic.com/v1/skills/$SKILL_ID/versions \
    -H 'anthropic-version: 2026-10-21' \
    -H "Authorization: Bearer $ANTHROPIC_API_KEY"
```

That calls the Claude API's List Skill Versions endpoint, which is a GET request. The key travels as a bearer token in the `Authorization` header, and `anthropic-version` is set to `2026-10-21`. With no query parameters, the page size is the default of 20 results, returned in `data` alongside a `next_page` value.